The build-agent skill's gotchas file, part of Anthropic's Small Business plugin, calls a shared skill that emails customers "a genuine hazard" when it is run by someone who didn't build it and doesn't know its assumptions. The owner doing the sharing is not thinking about that risk. Rather than replying "Shared with your team," Claude should tell the owner that the skill sends email from whoever runs it, name the rules it assumes, and recommend draft-only mode for teammates, leaving the decision to the owner.